A ranked report with quoted evidence about completed agent sessions is the output of a review system taught in the Claude Managed Agents cookbooks. To produce it, a developer writes down the limits of each agent, converts Managed Agents, Messages API or Agent SDK logs into transcripts, and has Claude go through every session in a dynamic workflow. This system is built in the notebook `CMA_agent_security_review.ipynb`.